A hook written for the TypeScript Agent SDK has two forms of answer available. It can give an asynchronous response, an object whose `async` field is the literal `true`, optionally joined by an `asyncTimeout` number. Otherwise it gives a synchronous response with its fields filled in directly. These forms are typed as `AsyncHookJSONOutput` and `SyncHookJSONOutput`, and the name for either one as a hook's return value is `HookJSONOutput`.

```typescript
const asyncOutput: HookJSONOutput = { async: true };
const syncOutput: HookJSONOutput = { continue: true };
```